**There's nothing left to report: my final progress update held the last of the job's output. Is an empty `completed` result valid?**

The Claude API will accept a `completed` result that has no `content`, so it is valid. It is still a poor way to finish an async tool call. With nothing to read, Claude might call the `wait` tool in expectation of more output. When a result with `"status": "running"` has already carried the last output, end the call with a final result that has one short sentence:

```json
{
  "type": "tool_result",
  "tool_use_id": "toolu_01",
  "content": "Job 12 has finished.",
  "status": "completed"
}
```

You don't need to repeat the earlier output. A brief statement that the job is over is enough.